**Aqua (Claude plugin)**

Aqua is a plugin listed in the Claude plugin marketplace on claude.com. Its name, also written AQUA, is an acronym for AI-powered Quality & Unified Application Engineering. The marketplace listing describes it as a staged workflow, meaning the work proceeds through a series of ordered stages. It accepts two starting points, a new project that exists only as an idea or a codebase that already exists, and it takes either one to shipped features.